# Minutes: monthly Claude Platform review at a language-learning company

**Attending:** mobile lead, platform engineer, training coordinator.

**Item 1: models for the Apple apps.** The mobile lead reported a release from January 5, 2027: iOS and macOS apps that use App Attest became able to call Claude Opus 5.6 and the Claude Fable models. The company's iPhone app uses App Attest, so the release applied to it. *Action:* the mobile lead will try Claude Opus 5.6 for grammar explanations.

**Item 2: Compliance API.** The platform engineer noted a second release of the same date. The user preferences endpoint of the Compliance API, then in beta, began to withhold the saved instructions of some members. The company has no integration with that endpoint, so the item was recorded for information only.

**Item 3: plugins.** On January 7, 2027, Git-synced updates to member-owned plugins gained the ability to wait for their content scan. While an update waited, the member stayed on the version they already had. *Action:* the platform engineer will pass this on to members who maintain plugins.

**Item 4: learning plan.** The training coordinator proposed one resource for each need.

| Need | Resource |
| --- | --- |
| Code samples and patterns | Claude Cookbook, platform.claude.com/cookbook |
| A deployable project to build on | Starter apps, GitHub repository `anthropics/claude-quickstarts` |
| Interactive courses | academy.claude.com/courses |
| Documentation for Claude Code, an agentic coding assistant | code.claude.com/docs |

The plan was approved.